Two checks tell a team whether to keep spending eval runs on a cheaper Claude model and effort setting. Is any untested combination estimated to cost less than the current passing configuration, the incumbent? Is the extension trigger firing, because the top tier failed at low effort and its passing settings price near the tier above the grid? When both answers are no, the incumbent stands as the result. That is the stop rule of the model × effort cost walk.